**All our catalog images sit on a CDN, so I just hand Claude the link. Is there any platform where that approach breaks?**

Yes, three: Amazon Bedrock, Amazon Bedrock (bedrock-runtime), and Claude Models on Google Cloud (Google managed). They accept base64 image sources and nothing else.

An `image` content block normally gets its picture in one of three ways: base64-encoded data embedded in the request body, a URL pointing to an image hosted online, or a `file_id` returned by the Files API after a one-time upload. On those three platforms, the second and third options are both unavailable, so switching from links to `file_id` won't help. Your application has to fetch each image from the CDN, base64-encode it, and embed the encoded data in the request.